**We want Claude to read PDF manuals and cite passages. Stay on the OpenAI SDK, or is a rewrite to Anthropic's own API worth it?**

Choose the native Claude API for this. PDF processing and citations belong to the full Claude API feature set, along with thinking and prompt caching, and Anthropic recommends the native API for access to that set.

The OpenAI SDK compatibility layer, which accepts OpenAI SDK calls on the Claude API, isn't being treated as disposable: it is intended to remain fully functional and free of breaking changes. Anthropic's priority, however, is the reliability and effectiveness of the native Claude API. The layer is primarily meant for testing and comparing models, so a product built around PDFs and citations has good reason to move.